When an administrator-managed settings document delivers the OpenTelemetry collector for Claude for Excel, PowerPoint, Word, and Outlook, activity is logged in records holding `event.name`, `duration_ms`, and the reported span's attributes, without tool output or reply text. A prompt is logged at the end of its turn as `office_agent.user_prompt`. A completed model call becomes `office_agent.api_request`. A call that is refused, fails, is cut off, or is stopped by the user becomes `office_agent.api_error`. A tool call with an `agent.tool_execution` span is logged, even with traces off, as `office_agent.tool_result`.